**Q: What shape does an MCP server entry take in the claude-quickstarts `Agent`?**

It's a dictionary. In the `agents` project of anthropics/claude-quickstarts, the `Agent` constructor accepts an `mcp_servers` list, and each entry in that list is a dictionary describing one server. The README's example configures a stdio server using three keys, `type`, `command` and `args`:

```python
mcp_servers=[
    {
        "type": "stdio",
        "command": "python",
        "args": ["-m", "mcp_server"],
    },
]
```

Here `type` is set to `"stdio"`, `command` is `"python"`, and `args` is the list `["-m", "mcp_server"]`. This argument sits next to `name`, `system` and `tools` in the call to `Agent(...)`, where `Agent` is imported with `from agents.agent import Agent`.